**Q: I break out of my loop on the first `session.status_idle` event, since idle means finished. Why do my Managed Agents runs end halfway?**

Idle does not always mean finished. A Claude Managed Agents session also goes idle when it needs a custom-tool result, with `stop_reason.type` equal to `requires_action`. Stop only when an idle event has another stop type, such as `end_turn` or `retries_exhausted`, or when `session.status_terminated` arrives. The Python `run_gate_loop` in the Claude Cookbook's MongoDB Atlas fraud-review example also skips idle events that have no `stop_reason`:

```python
for ev in stream:
    if ev.type == "session.status_idle":
        stop = getattr(ev, "stop_reason", None)
        if stop is None:
            continue
        if stop.type != "requires_action":
            break
        # answer the calls listed in stop.event_ids
    elif ev.type == "session.status_terminated":
        break
```